Opus, Sonnet, Haiku and Claude Fable 5.2 are models you can use in Claude Code. The default Opus model handles most coding well. Sonnet costs less on routine work. Haiku is a good fit for subagents, the helpers Claude delegates work to, when their jobs are simple. To use Claude Fable 5.2, run this command in the session:

```
/model fable
```